**How tres-invoice-bill-matching resolves the deposit account**

The `tres-invoice-bill-matching` skill in the TRES Finance plugin for Claude Code gives Claude an order for finding the deposit account, the ERP general ledger account passed to `matchApAr` as `depositAccountId`. Claude first reads the account pre-set on the bill or invoice:

```
erpBills.results[].depositAccount.id
erpInvoices.results[].depositAccount.id
```

If that id is non-null, Claude uses it without prompting and only mentions it in the summary. Otherwise Claude runs the query below and shows the ASSET-type accounts (cash, wallet and crypto GL accounts) as a numbered list for the user to choose from.

```
integrationAccount(integration: <erpId>, first: 100)
```